Oskar, a technical writer, learns that his Ubuntu workstation is moving to a network with no route to `downloads.claude.ai` and that IT will swap his Claude Desktop build. He starts copying months of chats into text files, expecting an uninstall to erase them.

The copying isn't needed. Claude Desktop on third-party (3P) has two Linux packages. The standard package fetches the VM workspace bundle and the Claude CLI binary from `downloads.claude.ai`, and the offline package has both built in. An administrator can install one package over the other, in either direction. Each user's conversations and settings stay in `~/.config/Claude-3p` through the switch.

For Oskar's move from standard to offline, IT picks an offline package whose version is the same as the installed version or newer. The offline `.deb` supports Ubuntu 22.04 or later, on x64 and Arm.